**How does a lawyer get Claude to see information kept in other systems?**

Use MCP, the Model Context Protocol. MCP allows information from other systems to be pulled into Claude, and connecting knowledge sources this way is one piece of guidance for lawyers adopting AI in Anthropic's December 8, 2025 article on its legal team, drawn from the experience of Associate General Counsel Mark Pike. The benefit, according to Anthropic's article, is that pulling this information in surfaces the right context at the right time. One example from the team: MCP servers connected Claude to a Google Drive folder of previous privacy impact assessments, so a lawyer could ask for a new one based on earlier ones.